Why would an old tool call still be in the prompt after the Claude API cleared newer-than-needed tool history around it? One explanation is how the application answered it. Tool result clearing (`clear_tool_uses_20250919`, beta header `context-management-2025-06-27`) normally removes the oldest tool interactions first, but it makes an exception that no configuration option overrides: both the call and its results stay when the call was answered with `status: "running"`.